With an hour left before a demo, a hackathon participant can add only one piece of design direction to her prompt for Claude and wonders whether asking about lettering alone is worthwhile. Anthropic's experience suggests it is. In "Improving frontend design through Skills," published November 12, 2025, Anthropic compared output from a base prompt with output from the same prompt plus a typography section called `<use_interesting_fonts>`, which steers Claude away from fonts like Inter and Roboto. Typography alone led to significant improvement, Anthropic reported. It also noticed a side effect, which it stated tentatively: the mandate to use more interesting fonts "seems to encourage the model to improve other aspects of the design as well." Anthropic adds that fonts are just one dimension, so cohesive looks also call for guidance on themes, motion and backgrounds.